**Can teammates see the files in a shared Claude project?**

*We're on the Team plan. I'd like to share our brand project with the channel leads, and I figured the files just sit in the background for Claude. One of them is embargoed. Fine to leave it in?*

Take it out if they shouldn't see it yet. Everyone you share a Claude project with can open its files, so they aren't visible only to Claude. On Team and Enterprise plans, sharing a project, which is a place for reusable files and instructions, lets teammates such as channel leads write from the same material. Before sharing, go through the files and leave out anything embargoed that those people aren't meant to see yet.